Most questions that reach a furniture maker's wood-finishing assistant need no internet at all. The developer enabled web access on the self-hosted Claude Managed Agents server for the rare lookup, and she'd like someone to sign off before each one, partly because every fetch adds a model request that the inference provider bills. Her stopgap is a system-prompt line telling the agent to ask first.

Claude Managed Agents has a feature for this: permission policies, which can require approval before an agent searches with `web_search` or fetches with `web_fetch`.

The server-wide web settings answer different questions. `web_tools.allowed_domains` and `web_tools.blocked_domains` decide which sites agents can read, and `web_tools.max_content_tokens` caps how much of each page the model reads. Approval also gives a checkpoint before a query or URL carries session text to the search service or a site.